**Q: I saw something called Promptless in the Claude marketplace. What is it for?**

Promptless is a plugin for working on documentation from inside Claude. Its listing at claude.com/marketplace/plugins/promptless carries the tagline "Search, read, and edit your documentation," and it has an "Add to Claude" button for connecting it. The stated purpose of the connection is to keep your documentation accurate and up to date without leaving your conversations with Claude. In practice, the listing describes a setup where you stay in the conversation you already have open while Claude looks through the docs and changes them, using tools such as `search_documentation`, `read_documentation_file` and `edit_documentation_file`.